**Decision guide: reviewing a supplier-caused flag before acting on it**

A supplier-caused flag in Anthropic's claude-for-manufacturing plugin is the payload through which `root-cause-capa` hands a quality finding to `supplier-quote-request`. The contract regards a supplier-caused determination as commercially significant, since it blames a vendor for a defect and sets off a search for another source. Chain 5 therefore holds the flag for a human owner. These questions map to the fields that a reviewer can check.

**What is being claimed?** Read `determination`, which is required and takes one of `supplier_caused`, `supplier_contributing` or `not_supplier_caused`.

**How strongly?** The required `confidence` field is `high`, `medium` or `low`.

**What supports it?** `evidence_for` is a required list, and every item in it cites its source.

**What contradicts it?** Look for `evidence_against`. An empty list satisfies the contract, but a missing field does not. The contract's reasoning is that passing along only supporting evidence would turn a ranked hypothesis into a confident claim.

**Did it reach a customer?** The required boolean `escape_occurred` records whether nonconforming parts got that far.

**Is there a pattern?** Two fields address this, and both are marked "Degrades" rather than required. `lot_clustering_observed` records whether failures clustered by material lot. `recurrence` is an enum with four values: `first_occurrence`, `recurrence_prior_capa_held`, `recurrence_prior_capa_failed` and `no_searchable_history`.

**Has a person approved it?** Approval is written into the payload itself. `approval_state` is `draft`, `approved` or `rejected`, and `approved_by` and `approved_at` are required to act. A `draft` flag is a finding to review. Only an `approved` flag starts a sourcing action, and `supplier-quote-request` must never infer approval from the fact that a flag exists.